**Worked example: getting to know a model with the dbt plugin for Claude**

The Claude marketplace listing for the dbt plugin says its purpose is to make dbt a native part of a user's AI workflow, one that helps the user understand a project, ship changes and answer questions from data faster, "with full context and less friction." The walk-through below is hypothetical. It pairs an analyst's questions with tools from the listing, using only the tool names as a guide, since the listing does not describe each tool.

An analyst has joined a team and has been asked to change one model in the team's dbt project.

1. *What models exist?* The names `get_all_models` and `get_mart_models` fit this opening question.
2. *What is this particular model?* The matching name is `get_model_details`.
3. *What is it connected to?* Three tools have names about relationships between models: `get_model_parents`, `get_model_children` and `get_related_models`.
4. *What state is it in?* The listing names `get_model_health` and `get_model_performance`.
5. *What does the data show?* The plugin includes two SQL tools, `text_to_sql` and `execute_sql`, whose names suit a question phrased in words and a statement ready to run.

Steps one to four use all eight of the plugin's listed model-related tools and serve the goal of understanding the project before shipping a change. Step five uses both SQL tools and serves the goal of answering a question from data.